Weekly planning calls at Hana's logistics firm are held in German, and her integration requests German transcripts from Zoom RTMS. She notices that the transcript sometimes changes language partway through a call, and she wants it to remain in German from start to finish.

Her transcript media handshake sets `src_language`, the fixed requested transcription language, but never mentions `enable_lid`, the boolean switch for Language Identification. The RTMS data types reference in the Zoom plugin, part of Anthropic's knowledge-work-plugins repository, says that an omitted `enable_lid` behaves like `true`: RTMS can automatically switch languages during transcription.

To stop the switching, Hana keeps German as her `src_language` and turns the switch off explicitly in the handshake:

```
enable_lid: false
```

With `enable_lid: false`, RTMS stays on the language given in `src_language` and does not auto-switch.